Before opening sales for an industry forum on Zoom Events, Sunita from the support team wants an internal page that shows every kind of pass on offer and the questions attendees are asked when they sign up. She does not want the page to edit anything.

The Zoom classic OAuth scopes `zoom_events_ticket_types:read` and `zoom_events_ticket_types:read:admin` match that need. In the Zoom plugin's classic scopes reference, part of Anthropic's knowledge-work-plugins repository, both carry the description "View all event ticket types". An OAuth scope is the permission an app requests from Zoom.

Each scope covers three APIs. List ticket types returns the kinds of pass. List registration questions for ticket type returns the questions tied to one ticket type, and List registration questions for an event returns those set for the event. Registration questions thus fall under the ticket-type scopes.